A GitHub Enterprise account connection on claude.ai is what a sender needs before Claude Tag can reach a registered GitHub Enterprise Server host's repository in a one-to-one direct message. If the sender hasn't connected that account yet, Claude answers with a link for connecting it. Once the account is connected, the sender asks Claude a second time to add the repository.